The `connected` status in Claude Platform OAuth linked billing (beta) says that a user profile has an active connection to your app. It appears in `connection_status.type` in the response of `GET /v1/user_profiles/{id}`. The status makes no promise that a request will bill the customer. Your app therefore has to handle the `403` codes and the two `402` billing errors on every request that bills a customer.